**Q: Our API docs keep drifting from the code. Can Claude Code Action help, and can it stay quiet on pull requests that don't touch the API?**

The Claude Code Action solutions guide has a workflow for this, Documentation Sync on API Changes, whose stated use is keeping docs up to date when API code changes. It relies on a path-specific trigger:

```yaml
name: Sync API Documentation
on:
  pull_request:
    types: [opened, synchronize]
    paths:
      - "src/api/**/*.ts"
      - "src/routes/**/*.ts"
```

The `opened` type covers new pull requests and `synchronize` covers new commits. The `paths` list limits the trigger to changes in `.ts` files under `src/api` and `src/routes`. The guide gives the expected output as API documentation automatically updated with code changes.